The port bugs in Run 2 of the Claude Code Migration Kit (tinyexpr, C to Rust) shared one root cause, a silent rulebook gap. The C code uses a single sentinel, NULL, for both allocation failure and structural parse errors, and the translation mapped both the same way. After a rule amendment was written, a sweep found the same pattern in three more places no test exercises. The run notes present this as evidence for the fix-the-rule-not-the-instance loop: one failing test, one amended rule, four corrected sites.